**In an unattended `claude -p` run, who approves an action when the auto mode classifier transcript exceeds the context window?**

Interactive Claude Code sessions fall back to a manual permission prompt, but a `-p` run may have no permission host to answer prompts. In that case the action doesn't run unless a PermissionRequest hook allows it. If a background subagent in that run requested the action, it can fail instead, with an error result containing:

```text
Agent aborted: auto mode classifier transcript exceeded context window in headless mode
```

Both the subagent and the run continue after that failure. This situation arises when the conversation is too long for the classifier request and Claude Code can't compact it on its own.